ZAK tokens (Zoom Access Keys) do not have to come from a meeting participant, and the Zoom plugin's bot authentication reference flags the opposite belief as a common mistake. A ZAK from any Zoom account satisfies the "Only Authenticated Users" requirement. There is also no concurrency limit, so a single service account can generate unlimited tokens. The reference advises creating one such account, for example `meeting-bot@company.com`, for all bots.